Imagine an edit to an agent's system prompt turns out worse than the wording it replaced. With Claude Managed Agents (beta), no deploy is required to go back, because that edit, like every update that changes the agent, created a separate server-side version. Create sessions against the earlier version to roll back, or against the newer one to promote it. The Python call takes the agent's `id` together with the chosen `version`:

```python
client.beta.sessions.create(
    agent={"type": "agent", "id": agent.id, "version": agent.version},
    environment_id=environment.id,
)
```